Claude Platform's Usage and Cost Analytics API (beta) caps the span between `starting_at` and the end of a request at 31 days. The cap tightens to 24 hours when `time_bucket_width`, the parameter that slices results by time, is `1m`. Both `/v1/organizations/analytics/usage` and `/v1/organizations/analytics/cost` follow this rule. For anything longer, divide the period into pieces that fit and send one request for each piece.